An operations lead in Edinburgh is asked whether a lawyer has reviewed the entity filing she wants to record, and she has no lawyer to call. The entity-compliance skill in the corporate-legal plugin (anthropics/claude-for-legal) covers this in the message it has Claude show non-lawyers before a filing. Anyone who needs to find an attorney, solicitor, barrister or other authorised legal professional is pointed to the professional regulator for a referral service.

The skill names the regulator by place. In the US it is the state bar. In England & Wales it is the SRA or the Bar Standards Board. In Scotland, Northern Ireland, Ireland, Canada or Australia it is the Law Society, which is where she would turn. Elsewhere, the user contacts the jurisdiction's equivalent body.